`bedrock`, given as the `platform` in a `provider "anthropic"` block, makes the Anthropic Terraform provider manage resources for Claude Managed Agents on Amazon Bedrock. Two more arguments are required beside it. `aws_account_id` holds the AWS account's ID, and `aws_region` holds a region taken from the AWS regions where Claude Managed Agents is available. `workspace_id` may also appear in the block, but it's optional on this platform.

```hcl
provider "anthropic" {
  platform       = "bedrock"
  aws_region     = "us-east-1"
  aws_account_id = "123456789012"
}
```